A maintenance assistant for a wind farm runs on Claude Models on Google Cloud (Anthropic managed), and a sister project runs on Claude Platform on AWS. Turbine manuals were replaced twice last week, and the developer wants a record of such file requests without writing a logging wrapper.

On both platforms, Files API requests are audited through the cloud provider's logs, which have to be turned on. For Claude Platform on AWS, the setting is AWS CloudTrail data events. For Claude Models on Google Cloud (Anthropic managed), it is Data Access logs in Cloud Audit Logs.

The Google Cloud logs have a gap: they can miss actions taken in the Claude Console. A technician who deletes a manual there may leave no entry. To cover those actions, the organization turns on the Compliance API and uses its Activity Feed, which records uploads, content downloads and deletions only while it is on.